Priya plans retail promotions and often hesitates before opening Claude. She can't tell in advance whether a request will need only a quick answer or will turn into reworking a sales spreadsheet, so she has to guess which mode to start in.

The new unified Claude experience on Enterprise plans removes that choice by bringing chat and Cowork together on web, desktop, and mobile. Every conversation starts as a chat. When Priya's task needs to run code or work with files, Claude continues the same conversation in a Cowork cloud session, an isolated cloud sandbox managed by Anthropic, and then returns the finished work for her review. She isn't asked to switch modes.

Admins see the feature as Chat and Cowork unified. It isn't yet available to organizations using zero data retention, the HIPAA-ready configuration, or customer-managed encryption keys.